A night operator typed "jam" on a five-minute stop that has since closed, and a fitter wrote "seized" on a different machine. The maintenance lead asks which wording puts a machine on the morning list of equipment to lock out.

The engine of the morning-plant-pulse skill, in Anthropic's Claude for Manufacturing plugin, lists a machine when a stop, maintenance order or diagnosis record says it seized, so the fitter's machine is listed. "Crash" and "locked up" also count on orders and diagnoses. Those two, along with "jam", "stuck", "froze" and "locked", count on an open repair order, an open stop or a stop of an hour or more. The short, closed jam meets none of those conditions.

Columns that name a line, cell, site, customer or product, and bare part numbers, are searched only for "seized".